**A poller that should not wait for more sessions**

Not every process serving a self-hosted Claude Managed Agents (beta) environment should keep listening. A one-off run, for example, may need to handle the queued items and then let the program end. The work poller, created with `work.poller()` (TypeScript: `new WorkPoller()`; Go: `environments.NewWorkPoller()`), supports this by ending its polling when it finds the queue empty. Turn that behavior on with the `drain` option, written `Drain` in Go.